`inference_geo: "global"` tells the Claude API that inference may run in any available geography, and requests routed this way are billed at standard pricing. The 1.1x multiplier for US-only inference is not added. The parameter works on Claude 4.6 and later models. A Python SDK request at the standard rate:

```python
client = anthropic.Anthropic()

response = client.messages.create(
    model="claude-sonnet-5-6",
    max_tokens=1024,
    inference_geo="global",
    messages=[{"role": "user", "content": "Suggest a name for a hiking app."}],
)
print(response.usage.inference_geo)
```